"`bedrock` only" is one of several labels that tie a self-hosted Claude Managed Agents setting to a single provider, store, or secret manager. Setting such a key while a different one is in use stops the server from starting. Two problems in the YAML settings file have the same result: a setting labeled "Environment only" that is placed in the file, and a key that the server doesn't know. For an unknown key, the error message says where in the file the key is.